**New here. Our compliance feed shows `inference_hooks_circuit_breaker_tripped`. Did an admin switch something off?**

No, this one happens automatically. Inference hooks send requests to your organization's own endpoint for inspection, and a circuit breaker guards that arrangement. When calls to your Inference hooks endpoint fail often enough to cross a failure threshold, the breaker trips and inspection is suspended to protect live traffic. The `inference_hooks_circuit_breaker_tripped` activity in the Compliance API feed (`GET /v1/compliance/activities`) is the record of that trip. Since the cause is failing calls to your endpoint, checking the health of that endpoint is the place to begin.